**I'm wary of turning on cache diagnostics in production. If the comparison goes wrong, does my Claude request error out?**

It won't. Cache diagnostics, the Messages API feature that compares a request with a previous one to explain prompt cache misses, is best-effort and never blocks or fails a request. When diagnostic information isn't available, `cache_miss_reason.type` is `unavailable`. When the comparison was still running, you get `cache_miss_reason: null`, which is inconclusive, so check the next turn.

Guard for null values before reading `type`. With a `response` from the Python SDK's `client.beta.messages.create`:

```python
if (
    response.diagnostics is not None
    and response.diagnostics.cache_miss_reason is not None
):
    print(response.diagnostics.cache_miss_reason.type)
```